**On what basis does Claude pick one MCP tool over another when lots are attached? Curious before I publish my server.**

Names and descriptions drive the choice. When many tools are available through the MCP connector (beta) on the Messages API, a model such as `claude-opus-5-6` selects among them based on each tool's name and its description. Clear, specific descriptions improve selection accuracy.

As a server author, you control that text, so say exactly what each tool does. "Returns open support tickets for a given customer" tells Claude far more than "ticket helper". If your tools will sit among dozens of others across several servers, the developer calling the API can also consider `defer_loading` with the Tool search tool, so that only relevant tools are surfaced for each query.